**Before and after: same input, different result in Claude Code 2.1.212 to 2.1.216**

Some Claude Code releases changed what an existing command or pattern does. Five cases are compared here.

**`/fork` (changed in 2.1.212).** Before, it launched a subagent within the session. After, it copied the conversation into a new background session, listed as its own row in `claude agents`, while the user carried on working. The in-session subagent moved to `/subtask`.

**`docker` with daemon-redirect flags (changed in 2.1.214).** Before, a `docker` command carrying `--url`, `--connection`, `--identity` or Podman's remote mode ran without a permission prompt. After, it triggered one, and the Podman `docker` shim was included.

**`file` with certain flags (changed in 2.1.214).** Before, `file` commands using `-m`/`--magic-file` or `-f`/`--files-from` were auto-allowed as read-only. After, they required permission.

**`dir/**` in a hook `if:` condition (changed in 2.1.214).** After the change, this single-segment pattern matched only `<cwd>/dir`, the directory of that name under the current working directory. Any-depth matching called for `**/dir/**`. The narrowing applied to hooks, and `deny`/`ask` permission rules kept matching at any depth.

**`/rewind` with linked files (changed in 2.1.216).** After the change, the command no longer restored or deleted files through symlinks or hard links at tracked paths. It left those paths alone and reported how many it had skipped.

Only the `/fork` and hook cases came with a replacement spelling: `/subtask` for the old fork behavior and `**/dir/**` for any-depth matching.